**My chat code passes `content` as a string. What changes once there's an image, and does the question go above or below it?**

The call stays the same: vision in the Claude API TypeScript SDK uses the regular `client.messages.create`. The user message's `content` changes from a string to an array of blocks. In both standard patterns, URL and base64, the image block is first and the text block holding your question or instruction follows it.

```typescript
messages: [
  {
    role: "user",
    content: [
      { type: "image", source: { type: "url", url: "https://example.com/image.png" } },
      { type: "text", text: "What's in this image?" },
    ],
  },
],
```

For a local file, keep that order and replace the source with `{ type: "base64", media_type: "image/png", data: imageData }`, where `imageData` is the base64-encoded PNG.